**Q: I've been assuming that an old copy of the Privacy Currency Watch in the claude-for-legal privacy-legal plugin is still better than having nothing. Isn't it?**

The file itself takes the opposite view. The Privacy Currency Watch (`references/currency-watch.md`), which lists fast-moving areas of privacy law, says: "A stale watch list is worse than no watch list — it looks current while being wrong." Its rule is that once the last-verified date at the top is more than 90 days old, the file is to be treated as stale and each entry verified before it is relied on. Maintenance follows the same logic: anyone who updates any entry is also supposed to update the last-verified date at the top. That date read 2026-05-10 in the May 2026 version.